**Postmortem: highlights in the wrong place in a Claude citations viewer**

*Summary.* Our study tool sends course material to the Claude API with the citations feature enabled and highlights the passage behind each claim. Testers saw PDF links open one page late, and lecture transcript highlights cover only a few letters.

*Cause.* The viewer treated every citation as a zero-based offset of one kind. The location format actually depends on the type of the cited document:

| Document type | What the range counts | First value | Chunking by the API |
|---|---|---|---|
| PDF | Pages | 1 | Text extracted, then split into sentences |
| Plain text | Characters | 0 | Split into sentences |
| Custom content | Content blocks in the list we supplied | 0 | None |

End values are exclusive for all three. Adding 1 to PDF page numbers produced the late pages. The transcripts were custom content documents, so their block indices were being misread as character positions.

*Why we mix types.* Plain text and PDF documents are divided into sentences automatically. Transcripts and bullet points need finer control over what a citation covers, and custom content provides it because the API keeps our blocks exactly as sent.

*Fixes.* The viewer now reads the citation's document index first. That index is 0-indexed over all documents in the original request, and it tells us which document, and therefore which unit, applies. The renderer also loops over every text block in the response, since an answer might span several, each able to hold a claim with its own list of supporting citations.

*Not a defect.* One tester expected a highlight on a chart in a PDF. Images in PDFs cannot be cited.